Sales operations staff keep asking a business intelligence developer for "that query from last time," so he wants a short set of examples they can reuse. The Sample Queries section of the domain template, part of the data-context-extractor skill in Anthropic's Data Analyst plugin, provides slots for SQL examples, each labelled by its purpose. The first is a basic query that applies the domain's standard filters, the conditions its queries always carry:

```sql
SELECT
    [columns]
FROM [table]
WHERE [standard_filters]
GROUP BY [grouping]
ORDER BY [ordering]
```

The second slot takes another common query. The third is for a more complex pattern built on a CTE, a named subquery introduced with `WITH ... AS`:

```sql
WITH [cte_name] AS (
    [CTE_LOGIC]
)
SELECT
    [final_columns]
FROM [cte_name]
[joins_and_filters]
```

He fills each placeholder and writes the purpose in the heading.